Suppose an MCP server fails while a workflow run, the background execution of an agent-written program, is underway in a Claude Managed Agents (beta) session. The run isn't over just because of that. Two more things have to happen: the problem must cause one of the run's threads to fail, and the workflow must allow that failure to end the run. When both hold, the run's result is an error of type `program_error`. Failures of the model, credentials, or billing follow the same path, and each is reported on the failing thread's stream as a `session.error`.